**Design note: one identity setup across several Claude and Console organizations**

A company running more than one Claude or Claude Console organization can avoid configuring single sign-on (SSO) separately for each. SSO settings are stored in a parent organization, and organizations linked to the same parent share its domain verification and SSO configuration. A company that holds a Claude Team or Enterprise plan alongside a Console organization is a case where this is useful.

**Constraint: the Identity Provider.** Each parent can be linked to only one Identity Provider (IdP), so every organization under that parent must be managed through the same IdP. The exception applies when the parent is enrolled in Centralized Management and also has a Claude Enterprise organization or an eligible Claude Platform organization. Outside that exception, two organizations that must stay on different IdPs can't sit under one parent.

**Where the shared settings live.** The Authentication section contains the SSO settings. The primary SSO connection is configured there, together with the policies that apply across multiple joined Claude or Console organizations. Such a policy should be designed with all the joined organizations in mind.

**Separating access under a shared parent.** Group mappings give control over provisioning within the parent. With group mappings enabled, a company decides which users are provisioned to which organizations under the parent and which roles they receive. For example, a company with an Enterprise organization and a Console organization under one parent could provision its developers to both and its other staff to the Enterprise organization alone.